# Briefing: Spotting Chat, Analytics and Design Tools

**Document.** "Knowledge MCP Search Strategies" is the title of `search-strategies.md`, a reference file belonging to the cowork-plugin-customizer skill. The skill sits in the cowork-plugin-management plugin of Anthropic's knowledge-work-plugins GitHub repository. The file describes itself as "Query patterns for gathering organizational context during plugin customization." This briefing covers three of its tool categories.

**Chat.** The suggested query is "Slack" OR "Teams" OR "Discord". In what comes back, the reference points to channel mentions and integration discussions as the things to look for.

**Analytics.** Two queries are suggested for this category. The first names products: "Datadog" OR "Grafana" OR "Mixpanel". The second names activities rather than products: "monitoring" OR "observability". Dashboard links and alert configurations are the evidence it lists.

**Design.** Searching "Figma" OR "Sketch" OR "Adobe XD" is the single suggested query. The reference says to look for design file links and handoff discussions.

**Points to remember.** Each of the three categories names exactly three candidate products, joined by OR. Analytics is the only one of the three with a second, vocabulary-based query. Discussions serve as evidence twice, as integration discussions for chat and handoff discussions for design. Links also serve twice, as dashboard links for analytics and design file links for design. Alert configurations appear only under analytics, and channel mentions appear only under chat.